"How much longer?" asks a customer of a moving-company quote bot built on `claude-opus-5-6`. A slow route estimate is still running under async tools on the Messages API, and the application is holding Claude's `wait` call, meaning that it has left the call unanswered.

The application stops holding, answers the wait call, and places the customer's text last, after any late results. Because a call stays running, Anthropic recommends adding a space and a fixed text to the end of the answer's `content`:

```json
{
  "role": "user",
  "content": [
    { "type": "tool_result", "tool_use_id": "toolu_02", "content": "No news. The wait ended after 45 seconds. If a message from the user follows that you have not answered and it needs a tool call, make that call now. Otherwise write your reply in a response with no call, even if you can only say that the work is still running. Do not call wait in that response." },
    { "type": "text", "text": "How much longer?" }
  ]
}
```

The added text asks Claude to deal with the customer's message instead of waiting again.